The prefix check's scope is everything that comes ahead of a thinking block in a Claude API request: `system`, `tools` and every earlier message. It runs on models with preserved thinking, the feature that determines which resent reasoning a model can use, for example Claude Haiku 5.5 and Claude Opus 5.6. If any one of those parts changes, the block fails the check and the request can get a 400 error. The safe practice is to add to a conversation and never modify what is already there.